"Which page is 0 and which is 1?" asks a developer reading the logs of a procurement tool that summarizes vendor software. For Acme Dashboard, the tool sent a "Product Overview" page up front, and Claude later fetched "Pricing Plans" through a knowledge base tool.

Both pages reached the Claude Messages API as `search_result` blocks with citations enabled, in a request to `claude-opus-5-6`. The `search_result_index` in each citation follows the order in which those blocks appear in the conversation:

| Result | Where it was sent | `search_result_index` |
| --- | --- | --- |
| Product Overview | First user message, pre-fetched | 0 |
| Pricing Plans | Later `tool_result` | 1 |

The tool's result does not start again from 0, because the count runs across all messages and tool results in the request. A sentence about real-time alerting is cited with index 0, and one about the Starter plan with index 1.